A developer at a travel agency maintains an itinerary template on a Model Context Protocol (MCP) server. Sometimes the server discovers only after the request arrives that it needs one more detail, such as which of two airports the traveler prefers. Her workaround is to guess.

MCP specification version 2026-07-28 lets the server ask. The template is an MCP prompt, which clients retrieve with `prompts/get`. A server MAY respond to `prompts/get` with an `InputRequiredResult`, which indicates that additional input is needed before the prompt can be resolved. The exchange follows the protocol's multi round-trip requests mechanism: the client retries the request and includes `inputResponses` in the request parameters. If the server provided `requestState`, the client includes that in the parameters as well. Her server can return `InputRequiredResult` for the airport question and resolve the itinerary prompt when the retried request brings the answer.